**I put my proxy and certificate variables in a settings file, but my Claude Code cloud session acts as if they aren't there. Does it matter where I start the session from?**

The starting point makes no difference. In any Anthropic-hosted cloud session, Claude Code ignores the proxy variables (such as `HTTPS_PROXY`, `HTTP_PROXY` and `NO_PROXY`) when they come from the `env` block of a settings file. The same applies to these six variables:

* `CLAUDE_CODE_CLIENT_CERT`
* `CLAUDE_CODE_CLIENT_KEY`
* `CLAUDE_CODE_CLIENT_KEY_PASSPHRASE`
* `NODE_EXTRA_CA_CERTS`
* `NODE_TLS_REJECT_UNAUTHORIZED`
* `CLAUDE_CODE_OAUTH_SCOPES`

A proxy address, mTLS client certificate or custom CA path in a settings file `env` block therefore has no effect on a cloud session.